After adding a value to a project tag key through the Claude Admin API, the response reports the value's text in `value`, the `tkey_`-prefixed ID of its key in `project_tag_key_id`, a `created_at` datetime, and its archive state in `archived_at`. That last field stays `null` for an active value and otherwise gives the RFC 3339 time of archiving. A `type` field is fixed at `project_tag_value`. Together these fields make up the `BetaProjectTagValue` object, which the beta Add Project Tag Value endpoint returns to eligible Claude Enterprise organizations.